# Troubleshooting Compliance Settings responses in the Claude API

These entries cover `GET /v1/organizations/compliance_settings`, the beta organization endpoint that returns an organization's Compliance Settings.

**The response has no `access_transparency` field.**
This read-only field shows whether Access Transparency is on for the organization, as a `BetaAccessTransparency` object whose `type` is `"enabled"` or `"disabled"`. Two conditions must both hold for it to be returned. The request has to send `anthropic-beta: efs-2026-10-01`, and Access Transparency has to be available to the organization. If either is missing, the field is omitted. Check the header first. Both `anthropic-beta` (an array of AnthropicBeta values) and `anthropic-version` (a string) are optional on this endpoint, so a request can go out without the beta value that unlocks the additional parameters, accepted values and response fields.

**The GET request returns an error.**
One cause is that the Access Transparency status can't be read. In that situation, getting Compliance Settings returns an error instead of a status value.

**An update reported `access_transparency` as `disabled` unexpectedly.**
Updates handle an unreadable Access Transparency status differently from reads. The update still saves, but it reports `disabled` regardless of the real status. Get the settings again, with the beta header, to see the actual value.

**`state` differs from what the organization expected.**
The `state` field reflects whether the Compliance API is enabled. For an organization that sits under a parent organization, the value is inherited from the parent's configuration, or is `enabled` if the Compliance API is on for that organization by itself.